# Custom sessions in the Zoom Video SDK for React Native: two scenarios

The Zoom Plugin is a partner-built Claude plugin kept in the anthropics/knowledge-work-plugins repository on GitHub. Its README describes it as a plugin for planning, building and debugging Zoom integrations. One of its skills covers the Zoom Video SDK, and that skill includes reference material for React Native. Among those files is `high-level-scenarios.md`, which names four kinds of app: a branded mobile collaboration app, a telehealth/support app, a creator/live event companion, and enterprise field collaboration.

Two of the four use the word "custom", and they apply it to different things.

In the branded mobile collaboration app, the custom part is the interface. The reference tells the developer to build a custom session UI/UX, meaning the user interface and user experience of the session, with the developer's own controls. For interactions that take place during the session, it names two tools to use together: chat and the command channel.

In the creator/live event companion, the custom part is the session itself. The clients that join it belong either to the audience or to a host, and both kinds join custom sessions. The reference then says to enable features selectively, and it lists four: transcription, recording, share and moderation.

Read side by side, the branded app entry is concerned with what the session looks like and how participants interact inside it, while the event companion entry is concerned with who joins and which features are turned on.